A revenue operations analyst is asked to label the people at each account by the part they play in a deal, and every rep currently uses different words. He needs a short, fixed set of labels. The Common Room plugin's Contact Signals Interpretation Guide supplies one under the heading Spark Persona Classification. Spark is named in the plugin's README, alongside RoomieAI, as a provider of the research that grounds the plugin's outputs.

The classification has five personas: Champion, Economic Buyer, Technical Evaluator, End User and Gatekeeper. Each comes with a one-line definition describing the person's role, such as advocating internally, holding budget authority, evaluating fit and integration, using the product, or controlling access. The analyst can find the list in the contact-research skill's references folder in Anthropic's knowledge-work-plugins repository and apply those five names across accounts.